`registration_pending`, delivered with status `503`, tells you something definite about a version upload in the Claude Enterprise Plugins API: the version was stored, but its registration did not complete. Any other `5xx` from `POST /v1/organizations/plugins/{plugin_id}/versions` gives no such assurance, and the version might or might not have been stored. Finding out requires the plugin's `latest_version_id`, recorded before the upload was sent.